An automated nudge at a solar installer messages anyone whose Claude Code session has no cost code. Several engineers reply, annoyed, that they did set one or never had the option.

The script treats `"tags": {}` from the Compliance API's local session endpoints as proof of forgetfulness, and it isn't. The `tags` object reflects the session's latest retained Claude API call, and it is empty in cases such as these:

* The latest call had no tags.
* The latest call was made in a claude.ai project.
* The session's organization isn't eligible for tags, which are limited to eligible Claude Enterprise organizations.
* The session's organization uses a customer-managed encryption key.

A tag set after the latest call also stays invisible until the session's next call. Before nudging anyone, the developer should check the organization's eligibility and encryption key setup, and word the message as a question.